Claude Haiku 5.5, Claude Sonnet 5.5, Claude Opus 5.5, Claude Mythos 5.2 and Claude Fable 5.2 can run an earlier desktop-control tool when they are called on Amazon Bedrock. The general list for that tool is different: Claude Sonnet 4.6 and 5, Claude Opus 4.5, 4.6, 4.7, 4.8 and 5, Claude Mythos 5 and 5.1, and Claude Fable 5 and 5.1. The tool in question is `computer_20251124`, a beta version of computer use that needs the `computer-use-2025-11-24` beta header on every request.